Reviewing logs from a veterinary-clinic scheduler, an engineer sees the same shape again and again. Claude clicks a field, types a pet's name, and then asks for a picture of the screen, all in one response. She suspects wasted calls and considers filtering out the last one.

That closing call is normal for the computer use tool (`computer_toolset_20260801`). Several `tool_use` blocks in one response form a batch action, and a model that supports the toolset, such as `claude-opus-5-6`, typically finishes a batch with `screenshot`. The image lets it observe the outcome before determining what to do next.

She shouldn't drop the call. Her application runs the blocks in order and answers `screenshot` with a `tool_result` that holds an image and carries `"toolset_name": "computer"`. Leaving any block unanswered gets the next request rejected with an `invalid_request_error`. "Typically" isn't "always", so some batches will end on another action.